A language-tutoring company is moving its conversation partner from a direct Anthropic account to billing through AWS. The lead developer asks two questions: do the rules on how long data is kept change, and how does the organization get the option under which data is not retained?

Claude Platform on AWS, which Anthropic operates and AWS Marketplace bills, follows the same data retention policy as the first-party Claude API. The policy the team already knows continues to describe the new setup.

The option he has in mind is Zero Data Retention (ZDR). It is available on request on Claude Platform on AWS, and the way to enable it for an organization is to contact the Anthropic account representative. That conversation should also cover models, since Covered Models such as Claude Opus 5.6 require 30-day retention unless the organization qualifies to use them under ZDR.